**`StreamError::Connection` and its counterparts in other SDKs**

`StreamError::Connection(error)` is the Rust SDK's pattern for a connection that fails after a Claude API stream has started. Java reports the same drop as `AnthropicIoException`, and Ruby as `APIConnectionError`; both of those classes also cover client timeouts and earlier connection failures. In Go the drop is a non-`nil` `err` that isn't a `*anthropic.Error`. PHP is the exception, with no SDK class: the HTTP client raises its own exception, or nothing is raised.

```rust
match err {
    StreamError::Connection(error) => { /* dropped in mid-stream */ }
    _ => { /* other stream failures */ }
}
```